What can go wrong when Claude asks your code to read or change a file? The path may not exist. The text to replace may appear more than once, or not at all. Permissions may forbid creating, reading or modifying the file. Plan for these four situations when implementing the text editor tool of the Claude API (`str_replace_based_edit_tool`), and answer each with a descriptive message inside a `tool_result` marked `"is_error": true`.